**The Ruby hash that declares Claude's wait tool**

`{type: "wait_20261101", name: "wait", max_wait_seconds: 600}` is the complete wait tool entry for `tools` in the Claude Ruby SDK. It is an ordinary hash. The status of an unfinished call is an ordinary string too: a `tool_result` with `status: "running"`. These two pieces enable async tools on the Messages API, which let an application acknowledge a slow call now and send the outcome later. Retries are raised with a keyword argument:

```ruby
Anthropic::Client.new(max_retries: 10)
```

Don't put `is_error` on a block that has `status`.